Every time Idris, a backend developer, hits a confusing function, he copies it out of his editor, pastes it into a chat window in the browser, and then goes back for the helper files it depends on. Half of each message is pasted code.

The Claude Code extension for VS Code removes most of that copying. By default, Claude sees which file is open and what text is selected, and it can search and read the rest of the project to answer a question. Idris can highlight the function, type "What calls this, and why does it return early?" in the prompt box at the bottom of the chat panel, and press `Enter`. Claude sees the selection and can look through the other project files itself to find the callers and helpers.